The ID `claude-fable-5-2` calls Claude Fable 5.2 on the Claude API, where the model is available to all customers. Claude Fable 5.2 is designed for two kinds of work: reasoning that is demanding, and agentic tasks that stretch over a long horizon. This open availability contrasts with Claude Mythos 5.2, which has the same capabilities but goes to organizations verified through Anthropic's verification programs.